Multiple `tool_use` blocks in one assistant turn are normal in the Claude API, since parallel tool use is enabled unless a request turns it off. The switch is not among the top-level request parameters. It is a field of the `tool_choice` object called `disable_parallel_tool_use`, set to `true`. In Python, the argument to `client.messages.create` looks like this:

```python
tool_choice={"type": "auto", "disable_parallel_tool_use": True}
```

Check the `type` value when setting the field, because the resulting behavior varies with the `tool_choice` type.